**Worked example: a siege worker is cut off on round2_q3**

The `/math-proof:siege` skill of the math-proof plugin gives every worker a fixed prompt built around a query file stem, written {Q}. Take the stem `round2_q3`, with DIR as the run directory. The worker is told to read `DIR/round2_q3.md` first, to write its answer to `DIR/round2_q3.answer.md` as it goes, and, whatever the outcome, to make this the file's exact last line:

```
=== END OF ANSWER round2_q3 ===
```

The verbatim problem statement closes the prompt.

Suppose a usage limit stops this worker part-way, so the file has text but no end line. The orchestrating session does not look inside to find out; at most it confirms with `test -s` that the file exists. Once every worker of the wave has returned, it runs the bookkeeping script, which the skill writes as SCRIPT, with the wave's stems:

```
SCRIPT answers DIR {Q1} {Q2} …
```

The script checks for the end line, finds none, reports `round2_q3: partial` and moves the unfinished file to `DIR/round2_q3.partial.md`.

A fresh worker is then launched on the same query, and its prompt carries one extra paragraph, with the stem filled in for {Q}:

> An earlier worker's attempt at this task was cut off part-way; its unfinished answer is DIR/{Q}.partial.md — read it after the task file, use whatever in it you can check yourself, trust none of it as established, and write your own complete answer to DIR/{Q}.answer.md, ending with the end line above.

The query counts as answered when the script finds the end line in the new answer file.